**We have a hook that adds our GitHub token to `gh` commands as a flag. I heard Claude Code auto mode may refuse those soon. How should we rewrite it?**

Starting February 16, 2027, under auto mode's server-side classifier review, an action may not run when a hook has added a secret to it in a flag, header, or URL. If the Bash command doesn't read any variables, change the hook so the secret goes into a variable at the very start of the command:

```bash
GH_TOKEN=<token> gh pr list
```

This workaround covers only Bash commands that read no variables. For other actions, or when the rewritten command is still stopped, run the work in a permission mode other than auto.